Behavior that an agent begins on its own should be watched and checked against your risk profile, according to the health insurer Curative. The company gives two examples. In one, a member was turned away by the front desk of an in-network practice, and the agent asked that office to train its staff, then followed up to confirm the member got in. In the other, providers wanted a flyer for internal sharing, and the agent produced it with its Python tool although no policy directed it to. Both involved Gwen, Curative's contracting agent, which runs mostly on Claude Opus.